An online auction house lets its agent lower a lot's reserve price, but only with the seller's consent. The developer built a custom tool that messages the seller and assumed the agent would sit still until the reply came. One reserve dropped while the message was still unread.

The session runs on Claude Managed Agents with async tools (beta, header `managed-agents-2026-04-01`), where the agent calls its tools from scripts. A custom tool that asks a person for approval doesn't stop the agent's other work, so nothing was holding the price change back.

The safeguard has to sit on the price change itself. One option is to set the `always_ask` permission policy on the tool that performs the change. The other is to have the code that writes the new reserve check for the seller's approval first and refuse when there is none.